Running several coding agents at once has left a backend engineer's screen in disorder. He loses track of which window belongs to which task and wants to see how a heavy user arranges things.

In the Office Hours interview with Boris Cherny, Spotify's Niklas Gustavsson described his Claude Code use as "fairly vanilla." He said he runs it in a bunch of Max sessions in a terminal and usually has agents running in the background whenever he works. He keeps between 5 and 10 tabs open and adds panes, because he likes having a terminal for diffs and similar things. The overall layout is a matrix of Claude sessions and matching terminals across a set of work trees. The engineer could borrow the pattern by pairing each Claude session with its own terminal.